Building and managing research studies from an AI environment involves tools named for studies, screeners, surveys and consent forms. Three of them share the build prefix: `build_study`, `build_screener` and `build_survey`. Two more, `close_study` and `get_consent_forms`, belong to the same area of work. All five appear in the tool list of the Rally MCP plugin, rally-mcp, in the Claude marketplace.